**Two lists of verbs in the No Cows listing, compared**

The Claude marketplace listing for the No Cows plugin contains two sets of action words. They answer different questions and are easy to confuse.

| | Board management actions | Warned-about effects |
|---|---|---|
| Question answered | Which actions manage the no-cows board? | What consequences do some tools have? |
| Words used | claim, move, comment, label, propose, open a PR | post, publish, close, delete, change access |
| Count | six | five |
| Place named | the no-cows board | the no-cows board and Forgejo |

The first set belongs to the feature description. There, board management closes a longer inventory of what No Cows covers: what is next, cards, goals, the Story, Jev's lessons and filing items. The six actions, ending with opening a PR (pull request), define what board management means for this plugin.

The second set is a caution. The listing says that some of the plugin's tools post, publish, close, delete or change access, and that they do so in Forgejo as well as on the board. Closing, deleting and changing access do not appear among the six board management verbs, so a reader who stops at the feature description would miss them.

The word "move" turns up in two senses. It is one of the board management actions, while the listing separately states of the tools that "none of them moves money."

For a tool-by-tool account, the No Cows listing refers readers to its README, under the heading "What this server's tools can do."